**Test plan: edge cases for a parser of Claude Managed Agents tool-use events (Python)**

A parser for Claude Managed Agents events must handle `agent.tool_use`, `agent.mcp_tool_use` and `agent.custom_tool_use`. Under any permission policy these carry `evaluated_permission`, the outcome of the permission check (`"allow"`, `"ask"` or `"deny"`), though some custom-tool events lack it. The `evaluation` object, which names the policy, can be missing too. The helper under test works on events as plain dicts:

```python
def policy_of(event):
    evaluation = event.get("evaluation")
    if evaluation is not None:
        return evaluation.get("type")
    return {"allow": "always_allow", "ask": "always_ask"}.get(
        event.get("evaluated_permission")
    )
```

Cases to cover:

1. **Old event, `"allow"`, no `evaluation`.** Events recorded before the field existed don't have it. Expect `always_allow`.
2. **Old event, `"ask"`, no `evaluation`.** Expect `always_ask`.
3. **`"deny"`, no `evaluation`.** The agent named a tool that isn't enabled in the session, and the server rejected it without evaluating a policy. Expect `None`, because no policy was involved.
4. **Custom-tool event without `evaluated_permission`.** Accessing the field must not raise an exception.
5. **Unfamiliar values.** Feed in an `evaluation.type` and a `reason_code` that the code has never seen. A client is expected to tolerate both, so the test passes when the event is processed without an error.
6. **`auto` fixtures.** When `evaluation.type` is `"auto"`, the nested `evaluation.evaluated_permission.type` always matches the event's top-level `evaluated_permission`. Build fixtures that way; one with `"ask"` on top and `"deny"` inside describes an event the server doesn't send, and the parser needs no tie-breaking rule for it.